Noor builds mobile apps and usually keeps four Claude Code sessions, an editor and several terminals open. A plugin install keeps failing with `Could not move the new copy of this plugin version into <path>`, and repeating the command straight away changes nothing.

This Claude Code error means the downloaded files couldn't be moved into the version's folder in the plugin cache, usually because another program was using it. There are two fixes, and the message tells you which one applies.

In the common case, close other Claude Code sessions, editors and terminals that are using the plugin's folder under `~/.claude/plugins/cache`, then run the install again:

```shell
claude plugin install <plugin>@<marketplace>
```

If the message says to check the plugin cache folder's permissions, restore your write permission on the folder it names and free disk space, then rerun the install. Noor's message says nothing about permissions, so she closes the other windows first.